Before asking Claude to summarize a client brief, a wedding photographer named Ilse moved the document into an empty directory. Her project folder held thousands of large images, and she assumed a cloud task would upload all of them along with the brief.

That shuffle wasn't needed to prevent a bulk upload. In Cowork, connected folders remain on the computer. When a task running in the cloud needs a file, Claude fetches a copy of just that one file. Ilse can connect the project folder as it is and ask for the summary; the brief gets copied because the task needs it, and the folder itself stays on her laptop.

The fetch goes through Claude Desktop, so the app has to be open at that moment. With the app closed, the task keeps running but can't reach her local files.